**Glossary: terms a developer meets around extended thinking**

**Extended thinking.** A deprecated Claude Platform setting in which the request fixes a thinking budget with `budget_tokens`. It exists for earlier models on which adaptive thinking isn't available.

**`"enabled"`.** The thinking type that selects extended thinking. A model without extended thinking support responds to it with a 400 error.

**`thinking_config_enabled`.** The entry on `messages` in the API reference that describes the request fields of extended thinking.

**Adaptive thinking.** The thinking type that requests with `budget_tokens` migrate to, in combination with effort.

**Shared rules.** Thinking blocks, their display, their streaming and their billing work the same way under extended and adaptive thinking. The rules for thinking with tool use also cover extended thinking.

**Interleaving.** Thinking that happens between tool calls. Under extended thinking it needs the `interleaved-thinking-2025-05-14` beta, and without that beta Claude doesn't think between calls. On models that reject `"enabled"`, adaptive thinking interleaves with no beta, and sending the beta changes nothing.

**Supported model IDs.** The feature lists five: `claude-mythos-preview`, `claude-haiku-4-5-20251001`, `claude-opus-4-6`, `claude-sonnet-4-6` and `claude-opus-4-5-20251101`.

**Stable platforms.** Extended thinking carries the status "stable" on the Claude API, Amazon Bedrock, Amazon Bedrock (`bedrock-runtime`), Claude Platform on AWS, Claude Models on Google Cloud (Anthropic managed), Claude Models on Google Cloud (Google managed) and Microsoft Foundry. That platform status sits alongside the deprecation of the setting itself, so a stable listing doesn't remove the reason to migrate.